**What rate shocks get applied when the LSEG fixed income review stress tests a portfolio?**

Seven shifts are specified, arranged symmetrically around an unchanged case. The scenario analysis step of `/review-fi-portfolio`, a command in the LSEG Financial Analytics Plugin in anthropics/financial-services, tells Claude to call the `yieldbook_scenario` tool with these rate shifts: -200bp, -100bp, -50bp, 0bp, +50bp, +100bp and +200bp. Here "bp" stands for basis points, so +100bp is a rise of one percentage point. After running the shifts, Claude is to identify which bonds contribute most to upside and downside risk. The final report presents the outcome as a scenario P&L (profit and loss) table with risk contributors.